**Q: I'm adding a diff viewer for our Claude prompt hillclimb. My usual layout is `index.html` plus `css/` and `js/` folders. Fine here?**

Fold it all into one self-contained static `.html` file. A hillclimb tries variants of your Claude app against an eval set, and its report builder produces `report.html`, which stays the deliverable. Give your page its own name, never `report.html`. Save it in the flow directory, with the script that generates it alongside:

```
.claude/hillclimb/<flow>/
  report.html        # from the builder
  diff-view.html     # your page
  make-diff-view.mjs # the script that builds it
```

If an inputs review comes first and the flow directory doesn't exist yet, create it. Build only what was asked for, and link to `report.html` for the rest.